Internal complexity limits in Claude structured outputs cap the size of compiled schemas. The Claude API compiles JSON schemas, more complex ones take longer, and the limits guard against excessive compilation times. Optional parameters, union types, nested objects, and tool count interact in ways that can inflate the compiled result disproportionately. A request may break these limits while still satisfying the explicit limit on tools with `strict: true`.